Sana builds an MCP client for iPhone and Android and wants servers to have evidence that a token request comes from her real app and not from an imitator borrowing its identity.

Her app uses a Client ID Metadata Document, a JSON description hosted at the HTTPS URL that serves as its `client_id`. Model Context Protocol proposal SEP-991 (created 2025-07-07, Final, a historical record; the current specification is authoritative) notes that such documents alone cannot stop localhost impersonation, and that platform-specific attestations could address it. It names iOS DeviceCheck and Android Play Integrity.

Sana would run a backend service that consumes the DeviceCheck or Play Integrity signatures and returns a JWT. That JWT is usable as the `private_key_jwt` authentication for the `token_endpoint_auth_method`. These attestations are not universally available, and fully mitigating the risk lies outside the proposal's scope.